# Questions and Answers: Reading a `RouteDecision` from the Zoom Plugin's Router

**What does the router return?** In the example router for `zoom-general`, a skill of the partner-built Zoom plugin in Anthropic's knowledge-work-plugins repository, `routeComplexQuery(query)` runs `detectSignals`, `pickPrimarySkill`, `buildChain` and `validateDecision`. Its `RouteDecision` carries `primarySkill`, `chainedSkills`, `confidence`, `rationale`, `needsClarification` and `warnings`.

**Where can I see why a skill was chosen?** Look at `rationale`:

```ts
const rationale = [
  `primary=${primarySkill}`,
  `signals=${JSON.stringify(signals)}`,
  `chained=${chainedSkills.join(',') || 'none'}`,
];
```

**Why did "component view" set two signals?** The phrase is a keyword for `meetingEmbed`, alongside "meeting sdk", "embed meeting", "join meeting ui" and "client view". It is also one for `meetingCustomUi`, alongside phrases like "custom meeting ui", "zoommtgembedded" and "zoomapproot". The separate `customVideo` signal needs "video sdk", "custom video", "attachvideo" or "peer-video-state-change".

**My prompt mentioned "component view" and "attachVideo". Why the warnings?** `validateDecision` warns when meeting embed, custom meeting UI or custom video intent disagrees with the primary skill, and here custom video does. It also advises preferring the Meeting SDK Component View unless the user explicitly wants a non-meeting session. Adding REST wording would bring a warning to keep the SDK primary and use REST only for resource workflows.

**Why are there chained skills I never named?** A Component View primary brings `zoom-meeting-sdk-web`. Webhooks or websockets bring `zoom-rest-api`, since event channels often pair with REST resource management. MCP plus REST adds both skills, minus whichever is primary. `contact-center` and `virtual-agent` chain each other when one is primary and the other's signal is present.

**When does it ask a follow-up?** In two cases: when MCP and REST signals both fire, and when the primary falls back to `zoom-general`, which prompts "Do you need SDK embed behavior, API resource automation, or event ingestion?"